`:ended` is the value to compare with `processing_status` when checking whether a Message Batch has finished in the Claude API Ruby SDK. It is a Symbol, as are all batch statuses and result types in this SDK. The String `"ended"` never matches it, so a check written with quotes stays false even for a finished batch.

```ruby
status = client.messages.batches.retrieve(batch.id).processing_status
status == :ended   # correct
status == "ended"  # never true
```